**I came across something called GoMarble while browsing Claude plugins. What is it supposed to be?**

GoMarble is a plugin listed in the Claude marketplace, and its listing describes it as "GoMarble's paid media agent inside Claude." Paid media here means advertising bought on platforms such as Meta, Google, TikTok, LinkedIn and Microsoft Ads, all five of which the listing names as connections. The plugin brings that advertising work into Claude, where a user can ask about performance, have creative analyzed or have a report built. According to the listing, any changes to accounts are proposed first and applied only after the user approves them.